Two front-end developers are pairing over a video call. The newcomer installed Claude in desktop VS Code this morning, while Mei has had it for a long time. When they compare screens, their chat panels don't match, and pointing each other to buttons gets confusing.

A setting can bring the two screens into line. The Claude Code extension for VS Code has a default design for first-time installs in desktop VS Code, as of v2.1.339, and that is the look the newcomer's fresh install starts with. Anyone whose chat panel looks different can get that design by turning on the **New Look** setting. Mei turns on **New Look** in her extension so that her panel uses the first-time-install design.